Two sessions created from the same agent can run different versions of it in Claude Managed Agents (beta), because agents are versioned. Imagine that an agent has moved past version 1. A Python call that identifies it with only a string, `agent=agent.id`, produces a session on whichever version is latest. A call that supplies `agent={"type": "agent", "id": agent.id, "version": 1}` produces a session pinned to version 1. The deciding factor is the form, string or object, of the `agent` argument to `client.beta.sessions.create`.